**Q: Is there a trick for shortening earlier tool results in my messages array while keeping later thinking blocks valid?**

On Claude models that run the preserved-thinking check, no. The check compares the conversation as sent. Client-side pruning, meaning collapsing bulky tool results to one-line extracts when a work phase completes, rewrites earlier turns. That invalidates every later thinking block, and there is no workaround. Anthropic's Preserved thinking page lists the affected models.

On those models, do two things instead. Size tool results and images before the first Claude API request that carries them, so they enter the history already small. Then clear later through the server-side edits, context editing or compaction, which the check does not count as edits.